**Could someone list everything that fits in the `model` field on agent create? I'm writing a config validator for Claude Managed Agents.**

Your validator should accept two shapes. The first is a plain string such as `model="claude-opus-5-6"`, a shorthand that uses `standard` speed. The second is the config object, which has a model `id` and three settings beside it:

- `speed`, for example `"fast"`
- `effort`, a level such as `"high"`
- `inference_geo`, either `"us"` or `"global"`

Valid objects look like this:

```
{id: "claude-opus-5-5", speed: "fast"}
{id: "claude-opus-5-6", effort: "high"}
{id: "claude-opus-5-6", inference_geo: "us"}
```

Treat `speed: "fast"` as conditional: in Managed Agents (beta) it works on Claude Opus 5.5 on the Claude API and Claude Models on Google Cloud (Anthropic managed), and on Claude Opus 5 on the Claude API only.